**Decision guide: top-level or per-message effort in a long cached Claude conversation**

Effort is a setting that trades cost for intelligence. On the Claude Messages API, a conversation already held in the prompt cache can change it in two ways: at the top level of the request, or per message. The two treat the cache differently.

**The evidence.** Anthropic tested both in October 2026 on Claude Fable 5.1, Claude Opus 5.5, Claude Sonnet 5.5, and Claude Haiku 5.5, with no tools, adaptive thinking, the 5-minute cache, a breakpoint on the 20,000-token system prompt, and automatic caching. The conversation was about 101,000 tokens long.

| Change | Read from cache | Written to cache | Prompt-side cost, Claude Fable 5.1 |
| --- | --- | --- | --- |
| Per-message effort | 101,000 | none | $0.025 |
| Top-level effort | 20,000 | 81,000 | $1.02 |

The top-level test moved Claude Fable 5.1 and Claude Sonnet 5.5 to `low`, and Claude Opus 5.5 and Claude Haiku 5.5 to `high`. Costs are for one request at list prices. For scale, a mid-conversation system message cost $0.026 on Claude Fable 5.1, and a system prompt edit cost $1.26.

**Choose per-message effort** when the cached history is long, because that request behaves like an unchanged one.

**Accept a top-level change** only when rewriting the cached messages is affordable. The system prompt stays cached, but the messages do not.

**If a new beta header is the worry:** a first per-message effort change may send a beta header for the first time partway through. A test on October 21, 2026 covered 5,000-token conversations on all four models and 100,000-token conversations on all but Claude Fable 5.1. The request with the new header read everything previously cached, 54 times out of 54. A system message sent with no beta header did so 15 times out of 15.